In a purchasing app, an agent asks permission before placing an order, and a manager taps Approve. The app then shows a spinner until the session reports that it is idle. Sometimes two managers answer the same request, and on self-hosted Claude Managed Agents 0.20.0 the second manager's spinner may never stop.

The second tap is a repeated answer to a tool call that is already closed. In 0.20.0, a client that approves, denies, or sends a result for a closed call might get no idle event. Code that blocks until `session.status_idle` arrives can therefore hang.

Change the client so that it doesn't wait for `session.status_idle` after answering a call that's already closed. The same applies to any backend worker that resends a tool result. Teams coming from 0.18.0 should review these code paths before the maintenance window.